**Who a message is attributed to in Anthropic's Compliance review API**

Attribution of a message in Anthropic's beta Compliance review API can point to four kinds of actor, each with a type of its own:

- `BetaComplianceReviewUserActor`
- `BetaComplianceReviewAPIActor`
- `BetaComplianceReviewServiceAccountActor`
- `BetaComplianceReviewFederatedActor`

Code that wants to know who is behind a message therefore has four variants to handle. The union type that gathers them, and that answers the question of attribution, is named `BetaComplianceReviewActor`.